A lower price comes with a blind spot when avatar and product are handed to Seedance reference-to-video (R2V) as separate images: the way they are combined stays unseen until the finished video arrives, and an unnatural hold on the product wastes the segment. The method uses one `--reference-image` flag for the avatar and another for the product, leaving R2V to build the interaction while it generates. The QuickDesign skill in anthropics/claude-plugins-community calls this option direct R2V multi-ref.